**Q: Our Claude Enterprise MCP tunnel's page lists a CA under Certificates that none of us recognize. If the Owner just revokes it, can we call it closed?**

Not necessarily. Work with an Owner through the procedure for revoking an unused certificate. It begins by ruling out an innocent cause: an old certificate authority (CA) that one of your installs still serves.

If the CA is still unexplained after that check, also follow the response for a compromised MCP tunnel. This holds even when the Owner has already revoked the CA. An unknown CA is serious because anyone who held a setup token before it was revoked or expired could have added one to the tunnel.